**Worked Example: Three Failures and an Incomplete Export**

This hypothetical case shows what the `root-cause-capa` skill in the Claude for Manufacturing plugin instructs Claude to do with thin evidence. A plant has three failed parts and supplies only scheduled files. That setup is sufficient, because the skill runs on exports alone and treats scheduled sensor and inspection files as the designed path.

**Sensor data.** The historian export ends before the parts were made. Claude is to say that the export does not cover the event window, and it must not treat the neighboring readings as though they were the event. Had there been no historian export at all, which the skill says is very common because most assets are not instrumented, the investigation would proceed on inspection, production and maintenance evidence with a note that sensor data was unavailable. Had inspection measurements been missing, no SPC (statistical process control) drift check would run, and Claude would reason from the condition as described.

**Clustering.** Two failures fall under one operator and one under another. The skill uses this very split, three failures divided two-to-one, as its example of something that is not a pattern, and Claude should state that plainly. If a larger sample did cluster by operator, Claude would name the pattern and not the person, since an investigation ending on an individual has usually stopped one question early.

**Maintenance.** The plant has neither Limble nor any live CMMS (maintenance management system) connector, a gap the skill considers minor. History comes through `data-consolidate`, and the maintenance-correlation check runs unchanged. The evidence appendix names maintenance as export-sourced, because any repair logged after the last export is absent from the timeline.

**Result.** Two candidate causes have equal support. Claude presents both and does not force a winner.